After inviting someone to an organization with the Claude API's beta endpoint `POST /v1/organizations/invites` (Create Invite), the caller gets back a record of the invite. It gives an identifier in `id`, such as `invite_015gWxCN9Hfg2QhZwTK7Mdeu`, the invitee's `email` and `role`, the current `status`, three time fields (`invited_at`, `expires_at`, `accepted_at`), the sender in `created_by`, and any groups in `rbac_group_ids`. Its `type` is always `"invite"`. This record is the `BetaOrganizationInvite` object.